**Fields of a vault credential object in a List Credentials response**

A vault credential returned by List Credentials, the beta Claude API endpoint `GET /v1/vaults/{vault_id}/credentials`, has these fields in Anthropic's example response: `id`, `type`, `vault_id`, `display_name`, `auth`, `metadata`, `created_at`, `updated_at` and `archived_at`. The `type` is `"vault_credential"`, and `archived_at` is null in that example.

```json
{
  "id": "vcrd_011CZkZEMt8gZan2iYPQfSkw",
  "archived_at": null,
  "auth": {
    "mcp_server_url": "https://example-server.modelcontextprotocol.io/sse",
    "type": "static_bearer"
  },
  "created_at": "2026-03-15T10:00:00Z",
  "metadata": {
    "environment": "production"
  },
  "type": "vault_credential",
  "updated_at": "2026-03-15T10:00:00Z",
  "vault_id": "vlt_011CZkZDLs7fYzm1hXNPeRjv",
  "display_name": "Example credential"
}
```